The admin panel of an event-planning app lets staff paste workspace IDs to see their Claude usage. It used to show "ID not recognized" on a typo, because the reporting call failed. Since a recent migration, that message never appears.

The panel depended on the legacy Usage and Cost API, which returns an error for an unknown API key or workspace ID. The beta Usage and Cost Analytics API (`/v1/organizations/analytics/usage` and `/cost`) treats an unrecognized ID as a filter value that matches nothing. A misspelled name in `models[]` behaves the same way. A typo therefore resembles an idle workspace.

The developer restores the warning by checking pasted values against the List Workspaces and List API Keys endpoints before querying. She also caps the input box, since each filter list, such as `workspace_ids[]` or `api_key_ids[]`, accepts up to 100 values.